Before estimating a sprint task, a developer on a construction bidding tool wants to know how much new code it takes to show one month of Anthropic staff views at a time. The tool's internal dashboard already pages through other entries in the Compliance API Activity Feed.

Little is new. Those views are Access Transparency events, delivered on that same feed as the `anthropic_access` activity type, and queries for them share three things with the rest of the feed:

- **Pagination** works as it does for other activity types.
- **Date-range filtering** uses `created_at.gte` for the start and `created_at.lt` for the end.
- **The response envelope** carries `has_more`, `first_id` and `last_id`.

The dashboard's existing paging and date code can stay as it is. The added piece is the filter `activity_types[]=anthropic_access` on requests to `https://api.anthropic.com/v1/compliance/activities`.